IAM setup for Managed Agents scheduled deployments (beta) on Claude Platform on AWS has three parts, all tied to the role in the agent's `execution_identity`:

* **Trust policy:** the service principal `aws-external-anthropic.amazonaws.com` may call `sts:AssumeRole` and `sts:SetSourceIdentity`.
* **Role permissions:** the role allows `aws-external-anthropic:CreateSession`, `sts:GetWebIdentityToken` and `sts:TagGetWebIdentityToken`.
* **Caller permissions:** the principal setting the role on the agent holds `iam:PassRole` on that role.

No managed policy grants `iam:PassRole`.